Strict adherence to effort levels is a behavior of Claude Opus 4.8 that is most pronounced at the low end. Effort is the parameter for tuning intelligence versus token spend. When it is set to `low` or `medium`, the model limits its work to what was asked and does not go beyond the request. This scoping is good for latency and for cost.